**Three edits for a new HIPAA rule in Claude Code**

Three pieces make up a new rule for the Claude Code plugin that holds mods and settings hooks to an administrator's blocks under HIPAA. A contributor documents it with a row in the README table whose columns are Rule, Event and What it holds, alongside `blocked-tool`, `unread-ceiling` and `direct-call`. They register it as a single hook plus its `.catch` handler in `hooks/register.ts`. Its own file goes in the `hooks/rules/` folder. These steps apply to the `hipaa-default` mod in the anthropics/claude-code repository.